October 31, 2026 (Pacific Time) divides Claude Team and Enterprise organizations into two groups, counted by when the organization was first created, even if it was later upgraded from another plan. Members of earlier organizations have to switch remembering on themselves. In organizations created on that date or later, Claude's memory begins enabled for each member who hasn't previously disabled it with the same account, and it can be switched off whenever the member likes. HIPAA-enabled, government-platform and Claude for Teachers organizations are exceptions where memory does not begin enabled.